**Handover note: three PHP services that reach Claude through AWS**

You are inheriting three services built on the Anthropic PHP SDK. All of them go through AWS, yet no two share a client class, because the SDK ships a separate class for each AWS route to Claude.

*Ticket summarizer.* This service runs on Amazon Bedrock's `bedrock-mantle` integration. Its class is `Anthropic\Bedrock\MantleClient`, and the AWS region goes into the constructor under the name `awsRegion`:

```php
use Anthropic\Bedrock\MantleClient;

$client = new MantleClient(awsRegion: $region);
```

*Nightly report job.* This one calls Bedrock's `InvokeModel` API, which the SDK covers with its `bedrock-runtime` client, `Anthropic\Bedrock\Client`. You get an instance from a static constructor, meaning a method called on the class itself. There are two to pick from, `::fromEnvironment()` and `::withCredentials()`, and the job uses the first. The class sits in the same namespace as `MantleClient`, so read the `use` line before assuming which Bedrock client a file contains.

*Catalog assistant.* Claude Platform on AWS is the third route, and its class, `Anthropic\Aws\Client`, lives outside the Bedrock namespace. Support for it is in beta. The client requires `aws/aws-sdk-php` as a soft dependency, so that package has to stay in the project for as long as this client does. The workspace ID can be supplied in code:

```php
$client = new Anthropic\Aws\Client(workspaceId: $workspaceId);
```

Alternatively, set the environment variable `ANTHROPIC_AWS_WORKSPACE_ID` and leave the ID out of the code.

| Service | Route | Class |
|---|---|---|
| Ticket summarizer | `bedrock-mantle` | `Anthropic\Bedrock\MantleClient` |
| Nightly report job | `bedrock-runtime` | `Anthropic\Bedrock\Client` |
| Catalog assistant | Claude Platform on AWS (beta) | `Anthropic\Aws\Client` |